Mei is a freelance Android developer hired to put a gym chain's website chatbot into its app. She has installed the Zoom plugin for Claude, the partner-built plugin in the GitHub repository anthropics/knowledge-work-plugins, and is unsure which of its skills to follow and in what order.

The use case "Virtual Agent Campaign Web and Mobile Wrapper" gives a skill chain, an ordered list of the plugin's skills for the job:

1. virtual-agent
2. virtual-agent/web
3. virtual-agent/android or virtual-agent/ios
4. contact-center

The third step is a choice of platform, so Mei takes virtual-agent/android, while a colleague on the iPhone app would take virtual-agent/ios. The web skill comes before the mobile one, as in the use case's typical flow, where web behavior is validated before the campaign URL is embedded in a WebView. Both paths finish with contact-center.